**Where's the setting that lets Claude click and type on my screen? It's not under Capabilities.**

The feature is computer use, and the switch is the **Enable computer use** toggle in the Claude Desktop app. It can be in either of two places. The first place to look is the Computer use section under Settings > Capabilities. When that page has no Computer use section, go to Settings > System and look under This computer. Turn the toggle on there. Computer use is in beta for Cowork and Claude Code on Pro, Max, and Ultra plans only, so Team and Enterprise plans don't have access at this time. Make sure you are also running the latest version of Claude Desktop, available at claude.com/download.